Taking a single workspace off the workspace list of an organization's OpenTelemetry destination is done in the Claude API with a DELETE request. Its path matches the one used for adding a workspace with POST, so the HTTP method is what tells the two apart:

```
DELETE /v1/organizations/telemetry_destinations/{destination_id}/workspaces/{workspace_id}
```

Each such request removes one workspace, and the operation is named Remove a Telemetry Destination Workspace.